Understanding a launch comes ahead of checking it against categories. A reviewer first needs a plain-English account of the product's function, its audience (current users, new users or a new segment), the line between what is new and what builds on already reviewed work, and any newly introduced data, vendors, claims or jurisdictions. Claude is asked to produce that account, prior to walking the checklist, by the launch-review skill in Anthropic's product-legal plugin, part of the claude-for-legal repository.